**Input billing for old thinking after leaving Claude Haiku 4.5**

A multi-turn application that moves from Claude Haiku 4.5 to Claude Sonnet 4.6 to get adaptive thinking will find earlier thinking counted in its billed input on the Claude API. The reason is a default tied to the model. Claude Haiku 4.5 removes prior thinking blocks from the context. Claude Sonnet 4.6, like the other Claude 4.6 and later models, retains them and charges for them as input.